**How to build the Level 2 vector database from the Claude Cookbook RAG guide**

These steps follow the Python code in the Claude Cookbook guide to Retrieval Augmented Generation (RAG), published July 2, 2024. They assume a JSON file of chunks that each have `chunk_heading`, `text` and a Claude-generated `summary`, plus a Voyage AI key, which the class reads from `VOYAGE_API_KEY` when no key is passed.

**1. Create the database and load the data.**

```python
level_two_db = SummaryIndexedVectorDB("anthropic_docs_v2")
level_two_db.load_data("data/anthropic_summary_indexed_docs.json")
```

**2. Know what the first run does.** Each chunk becomes a single string of heading, original text and summary. The strings go to Voyage AI's `voyage-2` model 128 at a time, in a loop that lets collections larger than 128 documents be embedded, and the batches are then flattened into one list.

```python
texts = [
    f"{item['chunk_heading']}\n\n{item['text']}\n\n{item['summary']}" for item in data
]
batch_size = 128
result = [
    self.client.embed(texts[i : i + batch_size], model="voyage-2").embeddings
    for i in range(0, len(texts), batch_size)
]
self.embeddings = [embedding for batch in result for embedding in batch]
```

**3. Let it save.** After embedding, `save_db()` makes the target directory with `os.makedirs(..., exist_ok=True)` and pickles a dict holding `embeddings`, `metadata` and the `query_cache` serialized as JSON.

**4. Run it again without re-embedding.** A later call to `load_data` returns at once if embeddings and metadata are already in memory. Otherwise, if the pickle file exists, it calls `load_db()`, which restores the three values with `pickle.load` and `json.loads`. The data file is read and Voyage AI is called only when both checks come up empty.

**5. Evaluate.** The guide passes `level_two_db` to two separate helpers: `evaluate_retrieval(retrieve_level_two, eval_data, level_two_db)` for retrieval metrics and `evaluate_end_to_end(answer_query_level_two, level_two_db, eval_data)` for answer accuracy.